The Claude API bash tool (`bash_20250124`) supports multistep tasks: Claude can chain commands across several tool calls, and your application runs each one in the same shell session. Asked to install the requests library, create a joke-fetching script and run it, Claude can first send `pip install requests`, then write the file with a heredoc beginning `cat > fetch_joke.py << 'EOF'`, and finally send `python fetch_joke.py`. The last step finds the script because the session maintains state between commands.